Before typing "confirmed," a senior estimator at a precision shop wants to know exactly what she is putting her name to. She is at Gate 3 of Chain 1 in the Claude for Manufacturing plugin, the point where the estimator confirms the design that the `rfq-to-quote` skill built from the customer's drawing. According to `approval-gates.md`, her yes covers what was shown at that gate and only that. Five things are included: this model, identified by its document reference or by the hand-entered feature list; these tolerances as read; these datum assumptions, with every inferred datum named; this operation list; and the answers given to the questions the model raised. This follows the plugin's general rule that an approval covers exactly the item shown, with its details.